**Our Claude Managed Agents job runs overnight from a Rust service. Can I just reply "allow" to everything that gets paused?**

No. Never allow every paused call, and deny when nobody is watching the run. In Managed Agents (beta), an `AgentToolUse` or `AgentMcpToolUse` event whose `evaluated_permission` is `Some(BetaManagedAgentsAgentEvaluatedPermission::Ask)` is paused for approval. A person or a rule of your own makes the decision, which you send as a tool confirmation:

```rust
use anthropic::types::beta::sessions::events::{
    BetaManagedAgentsAgentEvaluatedPermission as Permission,
    BetaManagedAgentsEventParams as UserEvent,
    BetaManagedAgentsStreamSessionEvents as Event,
    BetaManagedAgentsUserToolConfirmationResult as Decision, EventSendParams,
};

Event::AgentToolUse(call) if call.evaluated_permission == Some(Permission::Ask) => {
    let decision = if approve(&call.name, &call.input) { Decision::Allow } else { Decision::Deny };
    let reply = UserEvent::user_tool_confirmation(&call.id, decision);
    events.send(EventSendParams::builder().session_id(&session.id).events([reply]).build()).await?;
}
```

You write `approve`, and `events` is `client.beta().sessions().events()`.